A restaurant group's general manager once received a long, unranked list of dangers from a consultant, much of it about things she could not influence, with advice as vague as "monitor closely". Before opening a fourth location, she wonders what she would get by asking Claude through Anthropic's Operations plugin. The plugin's risk-assessment skill tells Claude what to deliver: "Produce a prioritized risk register with specific, actionable mitigations. Focus on risks that are controllable and material."

A risk register is a record of risks, each with fields such as likelihood, impact, risk level, mitigation and owner. The instruction addresses her complaints directly. The register is to be prioritized, the mitigations are to be specific and actionable, and the focus is on risks that are controllable and material. She can trigger the skill with a phrase such as "risk register".